Someone holding a Cardputer-Adv from claude.com/cwc-makers needs three things done to onboard it: the build-with-claude repo fetched, firmware flashed, and the Claude Buddy apps installed. One slash command covers all three for this Code-with-Claude Makers device, on the assumption that it is already connected over USB-C. That command is `/maker-setup`, defined in `commands/maker-setup.md` within the cwc-makers plugin of the anthropics/claude-plugins-official repository.